**Does `/legal-clinic:client-intake` tell us whether to take the case?**

It does not make that decision. The client-intake skill in the legal-clinic plugin, part of Anthropic's claude-for-legal repository, leaves case acceptance to the people in the law school clinic. Its instructions state the division of labor in four words: "Student analyzes, professor decides."

The skill does structure the interview, write up a case summary, spot issues across practice areas, flag possible conflicts and assign a triage classification of Urgent, Time-sensitive, Standard or May be out of scope. That classification is an input to triage and is explicitly not an acceptance decision. The student analyzes the case using the summary, and the supervising professor decides whether the clinic takes it.